**Q: When did support contacts start to matter for Claude Enterprise, and was it only for organizations that opted in?**

The Support contacts setting was scheduled to take effect on June 8, 2026, and that date applied to all Claude Enterprise plan organizations. Support contacts are the members your organization designates to reach Anthropic's human support team. After June 8, 2026, users who aren't designated as support contacts can only access AI support. The launch default had the feature turned on with Always include Admins and Owners checked, so Admins and Owners kept human support access without any configuration. A Primary Owner or Owner can extend access to other users by designating their groups in organization settings.